A postdoc named Tobias has been copying tables out of the Open Targets Platform and pasting them into Claude, then typing long notes to explain what the columns and scores mean. It works, but it is slow, and he worries that his explanations are incomplete.

Tobias can drop the workaround by using the Open Targets integration for Claude. The integration relies on Claude's ability to use remote connectors. It provides a purpose-built interface together with instruction for accessing and interpreting the data and analyses held within the Open Targets Platform, a tool for identifying and prioritizing potential therapeutic drug targets. In other words, it covers both halves of what Tobias was doing by hand: getting at the data and making sense of it. To begin, he opens Settings > Connectors in Claude, finds "Open Targets" and clicks "Connect".